"Picking the Right Model" is a Code with Claude workshop that shows how Claude Code can use a SKILL for two jobs. The first is to audit an existing LLM evaluation suite for reliability issues. The second is to sweep that eval, meaning run it across several models and inference parameters, namely extended thinking and effort. The sweep is meant to find the configuration with the best quality per dollar and quality per second for a given task.